Ravi writes the small HTTP wrapper that his museum's ticketing team uses to follow an agent's work live. A reviewer asks him which extra request headers the wrapper should let callers set, and whether they are mandatory.

The wrapper calls Stream Events, `GET /v1/sessions/{session_id}/events/stream`, which delivers the events of a Managed Agents session and belongs to the beta part of the Claude API. That endpoint accepts three optional headers:

- `anthropic-version`, a string
- `anthropic-beta`, an array of `AnthropicBeta` values
- `anthropic-workspace-id`, a string

Ravi can therefore model all three as optional arguments. He types `anthropic-version` and `anthropic-workspace-id` as single strings, and he gives `anthropic-beta` a list type, because it can hold more than one value.